`RenderToWindow` is the GDI drawing function in the Windows Video SDK guide of the partner-built Zoom plugin, part of Anthropic's knowledge-work-plugins repository. It displays frames from the Raw Data Pipe, the path where an app renders video itself after converting YUV to RGB. The function calls `GetDC(hwnd)`, fills a `BITMAPINFO`, reads the window size with `GetClientRect`, draws the frame across the full client rectangle with `StretchDIBits`, and finishes with `ReleaseDC(hwnd, hdc)`.

```cpp
void RenderToWindow(unsigned char* rgbBuffer, int width, int height, HWND hwnd) {
    HDC hdc = GetDC(hwnd);
    
    BITMAPINFO bmi = {};
    bmi.bmiHeader.biSize = sizeof(BITMAPINFOHEADER);
    bmi.bmiHeader.biWidth = width;
    bmi.bmiHeader.biHeight = -height;  // Negative for top-down
    bmi.bmiHeader.biPlanes = 1;
    bmi.bmiHeader.biBitCount = 24;
    bmi.bmiHeader.biCompression = BI_RGB;
    
    RECT rect;
    GetClientRect(hwnd, &rect);
    
    StretchDIBits(hdc,
        0, 0, rect.right, rect.bottom,  // Destination
        0, 0, width, height,             // Source
        rgbBuffer, &bmi,
        DIB_RGB_COLORS, SRCCOPY);
    
    ReleaseDC(hwnd, hdc);
}
```